**Spotting wakeups that don't belong to a `/loop` (TypeScript Agent SDK)**

Not every wakeup in the Claude TypeScript Agent SDK is part of a `/loop`. On Claude Code v2.1.354 or later, the tool result can flag the ones that aren't, and the flag covers both a call that set such a wakeup and a call that cancelled one. Since the boolean is optional, compare it with `true` explicitly. It is named `outsideLoop` and appears in the output of `ScheduleWakeup`.

```typescript
function isOutsideLoop(output: { outsideLoop?: boolean }) {
  return output.outsideLoop === true;
}
```